**Where did the risk detection controls go after setup? Self-hosted Claude Managed Agents console, and I can't spot a way to edit the agent list or switch it off.**

Both live in the **More actions** menu, shown as three dots (⋯). Choose **Select agents** to change which agents risk detection reviews. Choose **Turn off risk detection** to stop the checks. On the **Risk detection** page, the same menu holds the **Auto-pause** switch. Note that stopping the checks from this menu is separate from turning off the feature on the server. That second step means setting `serve: false` under `risk_detection` in the settings file and applying the change, after resuming any paused agents that you want to run again.